After a branch cleanup, Hana, a mobile developer, resumes a Claude Code session and learns that its `code-reviewer` agent is missing. The session is now on default tools with none of the agent's restrictions, and she wants them back.

Her first option is to re-create the custom agent's file and resume again. The location depends on the agent's scope:

```text
.claude/agents/<name>.md      (in the session's project)
~/.claude/agents/<name>.md    (personal agent)
```

Alternatively, she can resume with `--agent <name>`, giving the name of an agent that does exist, and the session runs as that agent.

Sometimes the file was never deleted. Claude Code searches the session's original directory only when that workspace is trusted. For a project-scoped agent in an untrusted directory, she runs Claude Code there once, accepts the trust dialog and then resumes.